To shrink an idle Amazon S3 bucket's footprint, a developer on a board-game rules helper proposes suspending versioning and stripping the lifecycle rules while leaving the bucket itself alone. The bucket served as customer-owned storage for Enterprise Frontier Safeguards (EFS), which is in beta, and the Claude Console lists it as **Draining**: no workspace uses it today, but one did.

That proposal should be rejected. While the status is **Draining**, five things stay in place:

1. The bucket
2. Its versioning
3. Its lifecycle rules
4. Its KMS key
5. Its IAM roles

The status ends only if the storage destination is deleted or the bucket is selected for a workspace again. When the destination can't be deleted, the developer should talk to the Anthropic account team before removing Anthropic's access.